**Q: So I've got a pile of smaller latency ideas for our Claude API service, beyond caching and picking a model. Can I just flip them all on at once and see what happens?**

Measure them separately first. In the measured latency search for a Claude API workload, every change other than caching, model, effort and thinking is measured once on its own. That step comes after caching has been measured and after model, effort and thinking have been swept together.

Next come combinations, which are sets of changes switched on together. They are tried on the best configurations from the sweep, where a configuration means one particular mix of model, effort level and thinking setting. Crossing every change with every other one is unaffordable on any real eval, which is why the work is staged.